**From empty sidebar to first reply**

Before a client call, the founder of a pet-sitting marketplace wants to watch an agent answer one question, using only the browser console of her self-hosted Claude Managed Agents server. She is signed in and unsure what to click.

There are three stages:

1. Create the agent. Select **Agents** in the sidebar, click **Create agent**, pick a starting point such as **Blank agent**, enter a name, and click **Create agent**. The agent's page opens.
2. Start a session. Click **Start session**, select an environment, and click **Create session**. Choose an environment that a worker is polling, because a blank agent's built-in tools run on a worker.
3. Send a message from the box at the bottom of the session's page.

The page then updates as the agent works.